**Our AKS cluster uses Calico. What does self-hosted Claude Managed Agents need there, and can we use `closed` egress to cut off the internet?**

The base requirement on Azure Kubernetes Service is a node pool with Pod Sandboxing, labeled `cma.anthropic.com/sandbox-node=true` and tainted `cma.anthropic.com/sandbox-node=true:NoSchedule`. Name your network policy engine in `aks.networkPolicy`; the choices are `cilium`, `calico` and `azure`.

Calico rules out `closed`, though. Both the `closed` and `gateway` egress modes need the `cilium` engine on AKS, along with LocalDNS (the per-node DNS proxy) turned off and extra setup described in the release archive's documentation. On any other engine, stay with `publicInternet`:

```yaml
platform: aks
aks:
  networkPolicy: calico
egress:
  mode: publicInternet
```

Test the chart on your cluster before agents do real work.